**The fan-out-then-verify pattern**

Fan-out-then-verify is the two-wave structure of a workflow in Anthropic's orchestration mode example for the Claude API. The first wave runs the subtasks as parallel subagents. Once it has completed, a second wave of verifiers, launched through the same subagent path, attempts to refute each result. A verifier re-derives the claims from the underlying material, such as the code under review, and defaults to refuted when it is uncertain. The orchestrator, meaning the main agent loop, receives every original result paired with its verdict so that it can weigh the two together.